A wedding-photography gallery service runs on a shared cluster, and its developer has begun drafting cluster deployment files just to learn whether Claude can call his internal album-sorting tools at all. That is more work than the question needs.

For a local try of MCP tunnels, the Claude Platform feature (in research preview, by access request) that links Claude to a private MCP server, the shortest path is Docker Compose with manual credential provisioning. The MCP tunnels quickstart takes this route: he copies the tunnel's domain and token from the Claude Console, generates a CA and server certificate with OpenSSL, uploads the CA certificate, and runs the containers on his own machine.

That setup is meant for local testing. When the gallery's tools go to production, the guides to follow are Deploy with Helm or Deploy with Docker Compose.